**Q: How does my MCP server tell clients that it has resources?**

It declares the `resources` capability. In the Model Context Protocol (MCP), resources are URI-identified data, such as files or database schemas, that a server shares as context for language models. The 2026-07-28 specification says that a server supporting them MUST declare the capability, so this step is required:

```json
{
  "capabilities": {
    "resources": {
      "listChanged": true,
      "subscribe": true
    }
  }
}
```

This example also turns on the capability's two optional features, `listChanged` for notifications about changes to the resource list and `subscribe` for update notifications about specific resources. The `resources` declaration itself is mandatory whether or not your server offers those two features.